Deploying advanced financial analysis solutions at scale, and the implementation best practices for doing so, was one subject of an on-demand session for investment research. A deep dive into financial MCP integrations was another; Anthropic says those integrations transform research workflows and make them seamless. Both subjects belong to the webinar on Claude's Financial Analysis Solution that Anthropic presented with British Columbia Investment Management Corporation (BCI).